**Claude for Excel starts its own conversation**

Claude for Excel does not inherit an earlier conversation with Claude, such as a credit analysis done in Claude Cowork. It begins a conversation of its own. Before switching to Excel, the user should ask Claude for a one-paragraph brief containing the cell references and the policy exceptions. With the workbook open, the user pastes that brief into the Claude for Excel sidebar, which gives the add-in what it needs to work on the spread.